# Design note: when an agent may run tool calls under Resumable Messages

An agent loop executes client tools, meaning tools that the application runs when Claude requests them. With the Resumable Messages beta enabled (header `resumption-2026-10-08`), one turn can span several responses, so the loop needs an explicit rule about when execution is allowed.

**First question: can the turn resume?** Every response has `stop_details` once the feature is enabled. The loop looks for `stop_details.resumption` equal to `{"type": "available", "token": "..."}`. It tests for `available` specifically, since `unavailable` and `available_on_other_model` (seen at a refusal) are different types and new ones can be added.

**Second question, asked only without an `available` token: what is `stop_reason`?**

| `stop_reason` | What the loop does |
| --- | --- |
| `tool_use` | Adds this response's `content` to the turn's `assistant` message, then handles the client tools |
| `refusal` | Runs none of the response's tool calls |
| `schema_enforcement_failed` (rare) | Discards the response and runs none of its tool calls |
| `end_turn` or a similar value | Treats the turn as ended |
| `max_tokens`, `server_timeout`, `pause_turn` | Recognizes that `resumption` has another type, such as `unavailable` |

**Scope of the tool step.** Looking at the final response alone is insufficient at `tool_use`. Earlier responses of the same turn can contain tool calls too, so the tool step has to account for the whole turn.

**Order of checks.** The presence of a tool call in a response is not permission to execute it. The loop reads `stop_reason` before dispatching, which keeps calls from refused or schema-failed responses away from the executor.